To have the Claude Code CLI and the Claude Code extension for VS Code both pick up the same provider configuration, save the variables in one shared place. Your guide for Microsoft Foundry, Amazon Bedrock, or Google Cloud's Agent Platform lists environment variables such as `CLAUDE_CODE_USE_FOUNDRY`. Add them to the settings file `~/.claude/settings.json`, inside its `env` block.